A consultant on Claude Ultra belongs to two Claude Console organizations: a scratch one for experiments and another that runs his invoice-parsing product. He plans to point his plan's monthly API credits at the scratch organization for now and switch later. His partner hopes to stack her own Max credits in the product organization too.

Linking is one to one. A Max, Ultra, or Team plan links to a single Console organization, and a Console organization can receive credits from just one plan. Subscribers also can't change the link themselves; moving it means contacting support.

The consultant should therefore link the organization he intends to build in, the one running the invoice parser, from the start. Once his Ultra plan supplies it, his partner's Max plan can't add credits there and needs a different organization.